A `PermissionDenied` hook in Claude Code captures the exact input of calls denied by auto mode, the mode in which a classifier checks tool calls. The hook receives that input as `tool_input`. A hook that also reads `reason` should expect two things: the value has no `Auto mode:` prefix, and it holds text such as `Blocked by classifier` instead of `No reason provided`.